A teacher getting printable lesson pages on a Design canvas is not supposed to be asked which design system to use. If the teacher names one, or if one is already marked as the default, Claude should apply it, and when neither holds it should leave the question unasked. That instruction appears in `rendering/claude-artifact.md`, which belongs to Anthropic's `k12-lesson-plan-creation` skill in the GitHub repository anthropics/k12-teacher-skills.